`cancel` takes the ID of a Message Batch and returns a `MessageBatch` object. In the Claude Java SDK it sits on `client.messages().batches()`, the path for batches of Messages API requests processed asynchronously. The returned object's `processingStatus()` reads `canceling`. That method returns a class and not a Java enum, so any comparison on it uses `equals`.

```java
MessageBatch canceled = client.messages().batches().cancel(batch.id());
System.out.println(canceled.processingStatus()); // canceling
```